The job of strict tool use, a stable Claude API feature, is enforcing JSON Schema compliance on the inputs that Claude writes for tools. Each tool declares its parameters in `input_schema`, and marking the tool with `strict: true` has those parameters validated against the declaration. The developer's own functions, which run the tool calls, then receive arguments of the correct type. This guarantee applies to responses whose stop reason is `tool_use`.